**`model_context_window_exceeded` marks a valid but limited response**

`model_context_window_exceeded` is the Claude Messages API `stop_reason` for generation that hit the model's context window limit before reaching `max_tokens`. The response remains valid, though the context window limited it, so treat it as truncated. Its practical benefit is that a request can ask for the maximum possible tokens even when the exact input size is unknown. Claude 4.5 and later models can return it directly; earlier models need the `model-context-window-exceeded-2025-08-26` beta header.